Marisol supports a chat tool that queries her farm co-op's records. It connects and lists its tools without trouble, but two requests go wrong. The price lookup shows `Tool execution failed`, and the slow yearly report ends in `Timeout error`.

The tool is the Python client from the Model Context Protocol (MCP) "Build an MCP client" tutorial, built on Python MCP SDK 2.4.0 or higher, and each message has its own remedy. For `Tool execution failed`, she should verify that the environment variables required by that tool are set.

For `Timeout error`, she should consider raising `read_timeout_seconds` on the `Client`. That is the MCP class imported in `client.py`, not the Anthropic client:

```python
from mcp import Client, MCPError, StdioServerParameters
```

Marisol checks the price tool's variables first, then tries a higher `read_timeout_seconds` for the report.